`sandbox.bwrapPath` and `sandbox.socatPath` are managed settings in Claude Code that pick which `bwrap` and `socat` programs the Linux sandbox starts. They matter because of a breaking change in version 2.1.346: the sandbox now starts the system's own `bwrap` and `socat`, even if other copies come first on `PATH`. The two settings are how different copies get chosen.